Nadia writes internal training guides about Claude Code, using Claude Code itself. Her prompts often mention a certain special word as plain subject matter, and she doesn't want it to trigger extra reasoning whenever it appears.

The word is `ultrathink`, a keyword that normally makes Claude Code add an in-context instruction requesting deeper reasoning for that turn, and in supported setups raises the turn to `xhigh` effort. She can turn the keyword off with an environment variable:

```bash
export CLAUDE_CODE_DISABLE_ULTRATHINK=1
```

Setting `CLAUDE_CODE_DISABLE_ULTRATHINK` to `1` disables the keyword, including its in-context instruction. It can be set in the shell, as above, or in a Claude Code settings file. Nadia should check her installation first, because this switch requires Claude Code v2.1.316 or later.